Claude Code Review has a verification stage for which an organization can set a preference. An organization that has never stated a preference gets the default, and its activity records in the Claude Compliance API leave the setting out, so a missing value should not be read as an explicit off. Once a preference exists, the `claude_code_review_config_updated` activity reports it in the boolean field `verification_enabled`.